Word (By Anthropic) is not affiliated with Microsoft Corporation, and Microsoft Corporation does not endorse it. The extension, listed in the Claude plugin marketplace, lets Claude work with Microsoft Word on macOS through AppleScript automation. Although it operates a Microsoft application, its listing states plainly that it "is not affiliated with or endorsed by Microsoft Corporation."